**Decision guide: gaps or no gaps after the baseline in the single agent loop kit**

In anthropics/single-agent-loop-kit, Step 1: Baseline runs the unchanged multi-agent system on a shared eval and then checks in with the person. What Claude recommends and asks at that point depends on how well the eval covers two things. A chain is a set of agents that run together in production. A break is a kind of damage a change can cause, such as a lost rule, an unwanted write or a dropped handoff.

**First, list what is uncovered.** The check-in names every chain or break that the eval does not cover and pairs each with the task Claude would add for it. Those that the next change touches go at the top of the list.

**If the eval has no gaps,** the check-in recommends the first change from the worklist and asks one question: "Make that change, on this eval? yes / the eval is missing something".

**If chains are uncovered,** the recommendation itself is different. Claude proposes adding the missing tasks and running them on the unchanged system first, and it attaches their token estimate. Running them early gives them a baseline row before anything changes. With gaps, the single question is "Add these tasks first? add / go ahead without".

**In both cases, wait.** The step tells Claude to hold off on changing the system until the person has answered. After the answer arrives, Claude ticks "Main eval agreed and baseline measured" in the plan's status list.